**Questions and answers: the Tally plugin for Claude**

**What is it?**
It is a plugin for creating Tally forms faster with AI. The Claude marketplace carries it under the name Tally, with the tagline "Create beautiful forms."

**Where is the listing?**
The page is claude.com/marketplace/plugins/tally, and it includes an "Add to Claude" link.

**Which kinds of form is it meant for?**
The listing calls it "Perfect for surveys, feedback forms, applications, and registrations." Those four uses are the ones it names, and the description is the listing's own.

**Do all of its tools concern building a form?**
Going by their names, not all of them do. The tool list includes `fetch_submissions` and `fetch_insights`, which refer to submissions and insights rather than to editing a form. Someone running a survey or a feedback form would find these two names in the same list as the tools that refer to blocks and questions.

**Is there a tool for documentation?**
Yes. The Tally plugin includes one named `search_documentation`.

**Does the listing explain what each tool returns?**
It does not. The tools, including `fetch_submissions`, `fetch_insights` and `search_documentation`, appear as a plain list of names beneath the short description of the plugin.